**Worked example: a Windows host in a Claude Desktop SSH session**

An administrator's Claude Desktop policy includes the sandbox, sets `blockReadsOutsideWorkingDirectories`, and isn't set to refuse hosts without a working sandbox. A developer on Claude Desktop 2.31226.0 or later connects over SSH to a Windows build machine, where Claude Code runs for the session.

First, a message appears: "Your organization's sandbox isn't running on `<host>`. Claude Code has no sandbox for that operating system". The matching `reason` is `unsupported`, and the fix is to use a macOS or Linux host.

The developer enters `/status` and finds **Off · can't start** in the **Sandbox** row. That value covers both `unsupported` and `cannot_start`, so the message is what tells the two apart. The other possible values are **On · Strict** for a policy sandbox reported on and running, **Off** for `overridden` with nothing running, **On · not fully applied** for `overridden` with a sandbox that Claude Desktop can't match to the policy, and **Couldn't check** for `unknown`.

Next, the developer attaches a log file, and Claude's file tools can't reach it. On a Windows host, `blockReadsOutsideWorkingDirectories` keeps attachments and the session's plugin files away from those tools. On other hosts, attached files stay readable.

Shell commands are less restricted here than the file tools. The key still confines the file tools on Windows, but shell commands can read outside the working directories, with only some of them needing approval.

Moving to Linux solves the attachment problem, yet the shell gap closes only if Claude Code's sandbox dependencies are on the new host. A host without them leaves shell commands just as free to read outside the working directories.